**Can I script the recovery from an archived operator account?**

*Our Linked billing operator service account got archived. My plan is to loop over customers with the unlink endpoint tonight and relink them quietly. Any catch?*

There are two. First, the unlink endpoint needs the archived account, so it can't do this job. You have to unlink each linked customer in the Claude Console, and that is the first recovery step.

Second, relinking involves your customers. In the Linked billing beta on the Claude API, where customers pay through their own Claude organization, a person with the Admin or Billing role at each customer has to link again after the operator (your app's billing service account) is archived. Agree on a time with them before you start unlinking.